**Our designer and I both want to tweak the same Claude Design prototype during a call tomorrow. Should we take turns so we aren't passing versions back and forth?**

Taking turns isn't necessary. Everyone who has edit access to a Claude Design design can be on the canvas at once, and each person sees the others' changes live as they are made. Edits also save as you go, which is why there is no Save button to press.

Before the call, open Share and confirm that your designer has "Can edit" access. The "Can view" and "Can comment" levels let someone inspect and play the prototype, with comments added at the second level, but neither allows changing the design. Your designer needs a Claude account to be invited.